Problems about circles, circumcenters and orthocenters tend not to yield to induction, invariants or extremal arguments. A solver stuck on olympiad geometry is instead pointed toward computing in coordinates (a "coordinate bash"), adding an auxiliary point, using power of a point, finding a spiral similarity or rotation, inverting the figure, or chasing angles. That guidance comes from the geometry-specific moves in `solver_heuristics.md`, which belongs to the math-olympiad plugin in Anthropic's claude-plugins-official repository.